Markifact's Display & Video 360 MCP, as described in the Claude marketplace listing for Display & Video 360 by Markifact, manages five things in Display & Video 360 (DV360): budgets, pacing, targeting, channels and keyword lists. The listing says that it also pulls reports. Any change it makes to these items waits for the user's approval, by the listing's account.